**Tags in Azure are just labels for humans, so can I leave off the `anthropic-org-…` one on my Claude encryption key?**

This tag is required. An Azure Key Vault key used for Claude's customer-managed encryption keys (CMEK) must carry the organization tag, and verification fails without it:

```text
anthropic-org-<ORGANIZATION_UUID>=true
```

`<ORGANIZATION_UUID>` is your Anthropic organization ID in lowercase, the UUID without the `org_` prefix. You can confirm the tag before committing. On both Claude Platform and Claude Enterprise, the dialog box where you enter the key details shows the **Organization tag**. Check that your key in Azure has that tag, then click **Add**. A careful check matters on Claude Enterprise, where adding a key can't be undone.